**How do I compare how many people use Claude Code in the terminal versus in Claude Desktop?**

Add the surface to your OpenTelemetry data, then count distinct accounts. This variable puts the `app.entrypoint` attribute on Claude Code's metrics and events:

```bash
export OTEL_METRICS_INCLUDE_ENTRYPOINT=true
```

For each entrypoint, count distinct `user.account_uuid` values on `claude_code.user_prompt` events. If you export only metrics, count them on `claude_code.token.usage`. Use `cli` for interactive CLI sessions, and combine `claude-desktop`, `claude-desktop-3p` and `remote_desktop` for the Claude Desktop Code tab.

The count has two gaps. In Claude Tag channel sessions, `user.account_uuid` doesn't identify people, and sessions with no Claude account don't carry the attribute at all.